**Installing the add-on a teammate recommended**

On her first week, Mei gets a chat message: "Grab token-chart, it's in your-org." She has Claude Code open and no idea what to type.

In this example, `token-chart` is a mod, a plugin that changes how Claude Code looks and behaves, and `your-org` is the marketplace that offers it. A mod installs as a plugin, named by the plugin's name, an `@`, and the marketplace's name. Inside a Claude Code session she runs:

```
/plugin install token-chart@your-org
```

From her shell, the equivalent is:

```
claude plugin install token-chart@your-org
```

Before running either, Mei should know who wrote it. A mod is code that runs with her permissions: it can read and write her files, start processes, and make network requests. Install mods only from trusted authors and marketplaces.